**Can I reset the Activity Feed by toggling the Compliance API off and on?**

*We generated lots of noisy events while testing. I assumed that cycling the toggle would give us a clean feed to start from.*

Cycling the toggle won't clear anything. Turning off Anthropic's Compliance API doesn't delete events that the Activity Feed, the record of organization-wide activity, already holds. Your test events stay.

What the switch does is stop new activity from being recorded. Recording stays stopped until the Compliance API is turned on again, and it resumes from that point. So the off-and-on cycle would leave the noise in place and also cost you whatever activity happened in between, which can't be recovered later. To narrow what you read, you can scope a query with the `activity_types[]` parameter.